A systems administrator at a manufacturing company finds that some developers start Code sessions in the mode that bypasses permissions. An email asking them to stop has had little effect.

In Claude Desktop on 3P, he can set `disableBypassPermissionsMode`, which removes bypass permissions mode. The app stops offering the mode, and a session that requests it is started in a stricter permission mode instead. This works independent of Claude Code managed-settings precedence, so he doesn't have to work out which managed settings win. The key requires Claude Desktop 1.46388.1 or later, which makes the installed version the first thing to check.

There is a second way to the same result. A separately deployed Claude Code managed-settings file that sets `permissions.disableBypassPermissionsMode` to `"disable"` removes the mode as well.